Local authority outranks whatever element list appears in a chart from Anthropic's litigation-legal plugin. Whether that authority is a Markman order, the governing statute, the circuit's pattern charge, NYPJI or CACI, it may differ from the chart and it always controls. The chart's own elements are drawn from the parsed claim language, the Restatement, or pattern jury instructions. This caution is part of the mandatory notice that heads every output of the `/claim-chart` skill.